The two `break` statements in a manual Claude Go SDK tool loop mark its two normal endings. The first fires when `resp.StopReason` is neither `anthropic.StopReasonPauseTurn` (handled earlier with `continue`) nor `anthropic.StopReasonToolUse`. The second covers a rare case: the stop reason says `tool_use`, yet the response contained no tool call, so the `toolResults` slice stayed empty.

```go
if resp.StopReason != anthropic.StopReasonToolUse {
    break
}
// ... run tool calls, fill toolResults ...
if len(toolResults) == 0 {
    break
}
```

That second exit keeps the loop from sending a user message with nothing in it.